When an agent scans its available Agent Skills, the question it faces is whether to act on the current task. A sentence opening with "This skill does..." reports what the skill is, while one opening with "Use this skill when..." tells the agent the moment to reach for it. The second form suits the decision being made. It is the imperative phrasing recommended for the `description` field in a skill's `SKILL.md` frontmatter.